For competitive intelligence, the included MCP server in Anthropic's product-management plugin is Similarweb, while Crayon and Klue are named as alternatives. Because the plugin describes workflows by category rather than by product, its files in the knowledge-work-plugins repository refer to whichever of these tools the user connects as `~~competitive intelligence`.